**The tool runner: what it is and where it runs**

When Claude uses tools, an application has to repeat a cycle. Claude asks for a tool, the application runs it, the result goes back to Claude, and the exchange continues. This cycle is called the agentic loop. The tool runner is a beta helper in Anthropic's SDKs for the Claude API that takes over this loop, along with error wrapping and type safety, so a developer doesn't have to handle tool calls, tool results and conversation management by hand.

Four jobs are automated. The tool runner executes a tool whenever Claude calls it. It carries out the request/response cycle with the API. It keeps track of conversation state. It also supplies type safety and validation. The developer's part is to define tools with the SDK's helpers and hand them to the runner.

Seven SDKs include the tool runner: Python, TypeScript, C#, Go, Java, PHP and Ruby.

The feature has beta status on every platform that offers it:

- Claude API
- Amazon Bedrock
- Amazon Bedrock (bedrock-runtime)
- Claude Platform on AWS
- Claude Models on Google Cloud (Anthropic managed)
- Claude Models on Google Cloud (Google managed)
- Microsoft Foundry

Some applications are better served without it. If a person has to approve a tool call, if the application needs custom logging, or if tools should run only under certain conditions, the manual loop is the right choice. In the manual loop, the developer's own code handles tool calls and results.